Tracking wasted spend, budget pacing, ad fatigue, search terms and return on ad spend (ROAS) can be done on a weekly or daily rhythm, through audits, or through alerts. Agencies may also want client reports, dashboards and a way to manage campaigns. All of these appear in one Claude marketplace listing, which offers weekly reports and daily checks alongside the audits, alerts and agency features: the listing for the Supermetrics Ads & Marketing Analytics plugin.